**My code executes the computer use and memory tools, so they can be async, right?**

*They're client tools, I run them, and I write the `tool_result`. I figured setting `status: "running"` on them is up to me.*

Running on your side isn't the criterion. Async tools on the Messages API apply only to custom tools that the request defines. Anthropic-schema client tools, such as the bash, text editor, memory, or computer use tool, can't be answered with a running result even though your application executes them.

When slow commands go through one of these tools, give the agent a custom tool for those commands. A build that takes minutes through the bash tool could become a custom `run_build` tool, which you answer right away with `status: "running"` and again when the build ends.